**Can I lift the spending limit on a Claude Managed Agents session for one big job and put it back afterwards?**

You can lift it, but you can't put it back. Setting `budget` to `null` in UpdateSession (`POST /v1/sessions/{session_id}`, beta header `managed-agents-2026-04-01`) removes the cap:

```json
{"budget": null}
```

Removal is one-way. A budget can never be added after a session has been created, so any session that needs a cap must receive it at create time, and this one would stay uncapped.

For a temporary increase, raise the cap instead of removing it. You can lower it again later, provided the new value exceeds the list cost already consumed. The amount is in cents, so "500" is $5.